A support engineer has reproduced a customer's checkout bug and wants it saved as a repeatable hand-run test. She types out the setup it needs, the clicks to make, and the state things should be in afterward, but she forgets to say where to file it.

The testdino-manual-tests skill, part of the TestDino plugin in the anthropics/claude-plugins-community GitHub repository, has two instructions for this moment. Claude is told to confirm or resolve the target suite first, before creating the case; `list_manual_test_suites` is the tool for finding a destination suite when needed. Claude is also told to include steps, preconditions, and postconditions when the user provides them.

Her setup notes become the preconditions, her clicks become the steps, and the final state becomes the postconditions. With the suite settled, the case is created in TestDino with `create_manual_test_case`.